**Input validation in Claude tool functions**

Input validation is a best practice for tool functions, the Python functions that Claude calls when it needs more data. A tool function should always check that its required parameters are present and valid before it does its work. This date/time tool, written for Claude on Google Cloud's Vertex AI, performs the check first and formats the date only afterward:

```python
from datetime import datetime

def get_current_datetime(date_format="%Y-%m-%d %H:%M:%S"):
    if not date_format:
        raise ValueError("date_format cannot be empty")
    return datetime.now().strftime(date_format)
```